**Planning our migration calendar. What are the dates for Claude Opus 4.8 fast mode going away, and which model should we move to?**

Anthropic deprecated fast mode for Claude Opus 4.8 on October 30, 2026, and set removal for November 30, 2026. The notice said that after removal, requests to `claude-opus-4-8` with `speed: "fast"` would return an error, so any code path still sending that combination needed to change before the second date.

The migration target for keeping fast mode was Claude Opus 5.5. Search your code and configuration for places where `claude-opus-4-8` is paired with `speed: "fast"`, and move those requests to Claude Opus 5.5. The notice concerned fast mode on Claude Opus 4.8 specifically.